**Q: I need a feature switched on in my company's Claude workspace, and a teammate needs a seat. Do I ask Anthropic support?**

Ask your own organization first. On Claude Team and Enterprise plans, members who need help with access, seats or features the organization manages, such as turning on a feature or adding a seat, should start internally.

To find the right person, open Settings > Account in Claude, which usually shows whom to ask. If your Owners have named an internal help contact for the organization, that contact is the one to approach. If they haven't named one, go to your Primary Owner.